**Planning an agent spend cap on discounted pricing**

A team with negotiated pricing sets a $5 cap on a Claude Managed Agents (beta) session and later finds it paused with less than $5 billed. That outcome is possible because discounts do not extend how far a session can go. The platform totals everything at public list rates and stops new model requests when that total reaches the cap. The total is called list cost, and it is the only figure a session budget compares against.